**Event shapes that cannot be turned back into a leaf**

Say a served event repeats a field name, holds a non-string value in a documented field, omits `type`, or carries a `type` that is an unknown variant of an Access Transparency type. No leaf can be rebuilt from such a record, so there is nothing to match with the entry committed in the beta transparency log. Anthropic's verifier, `axt-verify`, reports a verification failure for the event and returns exit status `1`.